# Worked Example: How `card-declines.md` Was Drafted and Corrected

This example follows one failure class through the fictional web-shop run in Anthropic's oncall-kit repository, which sets up Claude for a checkout on-call channel.

**Step 1: Split the history.** The On-Call Kit's Mine phase (Phase 1) started from 41 resolved incidents. It mined 33 and set 8 aside untouched as holdouts, to be replayed later as a test.

**Step 2: Review the clusters.** Clustering proposed five failure classes. A human saw that "card declines" and "3DS failures" were a single upstream pattern and merged them, then deleted a migration-era class that can't recur. `card-declines` survived alongside `webhook-lag` and `checkout-latency`, and 6 incidents stayed uncategorized.

**Step 3: Collect the drafts.** The phase produced three drafted references, a `lessons.md` seeded with 33 entries, and a routing tree with two flagged conflicts. CODEOWNERS named `@payments-core`, while threads showed `@risk-eng` actually responding to decline spikes.

**Step 4: Replay the holdouts.** In the Validate phase (Phase 3), the 8 reserved incidents were replayed and graded:

```
5 ✅ · 2 ⚠️ · 1 ❌ · 0 🚫 = 87% pass
```

**Step 5: Fix the miss.** The ❌ was a decline spike attributed to a deploy that was only coincidental. It produced a proposed diff to `card-declines.md`: "check the upstream processor's status feed *before* correlating with deploys". The order matters because a deploy that merely coincides with a spike can take the blame for it. The diff was applied, the gate passed, and the phase wrote its output to `replay-results.md`.